**Archiving an agent through Google Cloud: what's the URL, and where does the workspace go?**

On Google Cloud (Anthropic managed), the beta Archive Agent call for Managed Agents is a POST to `claude.googleapis.com`, and both the project and the workspace ID are segments of the path:

```
https://claude.googleapis.com/v1/projects/$ANTHROPIC_GOOGLE_CLOUD_PROJECT/locations/global/workspaces/$ANTHROPIC_GOOGLE_CLOUD_WORKSPACE_ID/invoke/v1/agents/$AGENT_ID/archive
```

Reading from left to right, the URL names the project, the location `global` and the workspace, and after `/invoke` comes the usual route `/v1/agents/{agent_id}/archive`. This differs from the Claude Platform on AWS example, which supplies the workspace in an `anthropic-workspace-id` header. The Google Cloud example sends no such header.